**Review checklist for a Zoom App modelled on the In-Client OAuth example**

A reviewer comparing an app with the In-Client OAuth with PKCE example from the partner-built Zoom plugin (zoom-apps-sdk skill, Anthropic's knowledge-work-plugins repository) can work through these questions.

**Is the SDK configured first?** The example imports `zoomSdk` from `@zoom/appssdk` and opens with `zoomSdk.config({ capabilities: ['authorize', 'onAuthorized', 'getUserContext'], version: '0.16' })`.

**Are the random values built the same way?** In the Express backend, the PKCE verifier, a secret string, is `crypto.randomBytes(32).toString('hex')`. The challenge derived from it is `crypto.createHash('sha256').update(verifier).digest('base64url')`. The state, a separate random value, is `crypto.randomBytes(16).toString('hex')`.

**Is the state checked before the code is exchanged?** This check is the example's CSRF protection in `/api/auth/token`. A state that differs from the session's copy gets HTTP 403:

```javascript
if (state !== req.session.state) {
  return res.status(403).json({ error: 'Invalid state' });
}
```

**Does the refresh step replace every stored value?** The `refreshTokens` helper POSTs to `https://zoom.us/oauth/token` with `grant_type: 'refresh_token'` and the stored `refresh_token`. It sends the same Basic header of base64-encoded client ID and client secret that the original code exchange uses, then writes back fresh values:

```javascript
req.session.tokens = {
  access_token: response.data.access_token,
  refresh_token: response.data.refresh_token,
  expires_at: Date.now() + (response.data.expires_in * 1000)
};
```

The access token, the refresh token and the expiry all come from Zoom's response, and the helper returns the updated token object.